Four IDs read from environment variables and one token-fetching function are what this Python example uses to call the Claude API from Google Cloud under Workload Identity Federation. The function gets a Google identity token through `fetch_id_token`. The IDs name the federation rule, organization, Anthropic service account and workspace. All five values go into the `anthropic` SDK class `WorkloadIdentityCredentials`.

```python
import os
import anthropic
import google.auth.transport.requests
import google.oauth2.id_token
from anthropic import WorkloadIdentityCredentials

AUDIENCE = "https://api.anthropic.com"


def fetch_google_identity_token() -> str:
    request = google.auth.transport.requests.Request()
    return google.oauth2.id_token.fetch_id_token(request, AUDIENCE)


client = anthropic.Anthropic(
    credentials=WorkloadIdentityCredentials(
        identity_token_provider=fetch_google_identity_token,
        federation_rule_id=os.environ["ANTHROPIC_FEDERATION_RULE_ID"],
        organization_id=os.environ["ANTHROPIC_ORGANIZATION_ID"],
        service_account_id=os.environ["ANTHROPIC_SERVICE_ACCOUNT_ID"],
        workspace_id=os.environ.get("ANTHROPIC_WORKSPACE_ID"),
    ),
)

message = client.messages.create(
    model="claude-opus-5-6",
    max_tokens=1024,
    messages=[{"role": "user", "content": "Summarize today's job queue"}],
)
print(next(block.text for block in message.content if block.type == "text"))
```